The chat summary is one of three output formats that the payroll-prep skill in Anthropic's Small Business plugin defines for a payroll run. It contains four items. These are the totals block (dates, hours and costs for the run), the variance line (the driver of any move over 10% from the prior period), the cash line (what the run takes from or needs in the account), and the flag count.